**Worked example: an auditor asks about capital gains**

An accountant using the TRES Finance plugin for Claude Code writes: "The auditor asked for our annual capital gains, down to the lot." No report is named, yet the request falls within the triggers of the `tres-report-advisor` skill. Those cover described goals such as "auditor needs proof" or "tax filing", as well as questions about which report to use, where data is found, how to export it, or how two reports differ.

The skill's instructions allow one clarifying question only when intent is genuinely ambiguous, and this request is clear. They call for one primary report with its tabs and columns, the API type for programmatic generation, relevant filters or date parameters, alternatives only where useful, and a length of 3-6 sentences. An answer in that shape could read:

> Use Realized Gains & Losses (`EXTENDED_RAW_TRANSACTIONS`). It shows realized gains per transaction, and the Summary Per Year tab gives annual totals. Since the auditor wants lot-level detail, add Cost Breakdown (`COST_BREAKDOWN_RAW_TRANSACTIONS`).

A broader audit request would draw on the four reports that the skill says auditors typically want. Asset Roll Forward covers quantity movement and Cost Basis Roll Forward covers cost basis movement. Ledger Reconciliation supplies the full reconciliation package, and Organization Wallets (`INTERNAL_ACCOUNTS`) serves as the wallet registry. The recommendation is the combination that fits what was asked. For tabs, columns and use cases across all 18 TRES reports, the skill refers to `references/report-catalog.md`.